**The `tools` array in an MCP `tools/list` response**

The `tools` array is what a Model Context Protocol (MCP) server returns, in protocol version 2026-07-28, when a client sends `tools/list`. Each element describes one available tool, so a single server can expose several tools at once while keeping clear boundaries between them. The key fields of each tool object are `name`, `title`, `description` and `inputSchema`. One element looks like this:

```json
{
  "name": "calculator_arithmetic",
  "title": "Calculator",
  "description": "Perform mathematical calculations including basic arithmetic, trigonometric functions, and algebraic operations",
  "inputSchema": {
    "type": "object",
    "properties": {
      "expression": {
        "type": "string",
        "description": "Mathematical expression to evaluate (e.g., '2 + 3 * 4', 'sin(30)', 'sqrt(16)')"
      }
    },
    "required": ["expression"]
  }
}
```